**A tutorial I found uses Claude Fable 5. Did Anthropic shut that model off? A coworker says it's gone.**

Your coworker is mistaken: Claude Fable 5 still works. Its lifecycle status is "Active (legacy)," which means you can keep calling it even though a newer model has taken its place in the lineup. It was released on June 9, 2026, and its Claude API model ID is `claude-fable-5`.

The current Fable model is Claude Fable 5.2, and Anthropic suggests that developers using Claude Fable 5 consider migrating to it. You can follow the tutorial with Claude Fable 5, but look at Claude Fable 5.2 for anything you plan to keep running. A migration guide describes what changes when moving from Claude Fable 5 to Claude Fable 5.2.